**Carrying a fallback credit token across platforms**

Fallback credit is in beta on several platforms, including the Claude API, Amazon Bedrock and Microsoft Foundry, under the header `fallback-credit-2026-07-01`. Its token removes the second caching charge when a refused request is retried on another model. An application that gets a refusal on the Claude API and sends the token in a retry to Microsoft Foundry has two ways forward: retry on the Claude API, or drop the token. The cross-platform attempt is rejected as a 400 `invalid_request_error`:

```text
fallback_credit_token: was issued on a different platform
```